A budgeting app built in-house at a renewable-energy group shows software spending per subsidiary. Its Claude tile is empty, because the developer doesn't want to chase a separate credential from each subsidiary to learn usage and cost.

A single key at the parent organization level, with the `read:analytics` scope, reports usage and cost across the parent organization. It has two requirements: it is available only with Centralized Management, and the parent organization needs at least one organization on the Claude Enterprise plan.

Either a parent organization owner or a parent organization admin can create it:

1. Go to admin.claude.com and open the API keys page under **Identity and access** (https://admin.claude.com/api-keys).
2. Click **Create key**.
3. Name the key.
4. Select the `read:analytics` scope.

The budgeting app then sends the key in the `Authorization` header as `Bearer <credential>`, or in the `x-api-key` header.